The `/review-contract` skill in the Legal plugin of Anthropic's knowledge-work-plugins repository tells Claude to include three things for each YELLOW (Negotiate) deviation, a clause outside the organization's standard position but within a negotiable range. Claude is to write specific redline language, meaning proposed replacement wording, that brings the term back to the standard position. It is also to give a fallback position in case the counterparty pushes back, and to estimate the business impact of accepting the clause as-is versus negotiating it.